Sometimes Code Review, the Team and Enterprise feature in which Claude reviews GitHub pull requests, leaves a note on the pull request instead of findings. This happens when the title of the **Claude Code Review** check run reads **Code review found no issues**. Bugs, security vulnerabilities, or other issues may still be present, because an AI review can overlook them.